**Q: I've used plenty of cost dashboards with a chatbot bolted on. How does Pelanor give Claude any real knowledge of my setup?**

According to Anthropic's case study on Pelanor, the company built its FinOps (cloud cost management) platform to make Claude an expert in each customer's specific cloud environment. Pelanor goes beyond showing billing data and maps the relationships between infrastructure costs and business activities. That mapping connects spending to applications, features, teams and even individual users. The case study says this mapping is what enables Claude, on Pelanor's platform, to answer questions about why a particular cost rose by tracing the increase to its cause.